**Where is the reasoning text in `agent.thinking` events? I want to log what the agent thought during my Bedrock session.**

That event has no reasoning text to log. On the session event stream for Managed Agents on Amazon Bedrock (beta Claude API), `agent.thinking` indicates that the agent is making forward progress through extended thinking. It is a progress signal, not a content carrier, and it has three fields:

- `type`: the value `"agent.thinking"`.
- `id`: a unique identifier for the event.
- `processed_at`: a date-time timestamp of when the thinking was produced.

You can use it to record that thinking took place and when, or to show a user that the agent is still advancing.